On Claude Opus 4.7, the `low`, `medium` and `high` values of the effort parameter (`output_config.effort` in the Messages API, which controls how many tokens a response spends) cover most everyday work. `low` is efficient but works best on short, scoped tasks, and a task with multiple sections should be paired with an explicit checklist. `medium` suits the average workflow that wants good results at reduced cost. `high` serves advanced use cases and is often the best balance of quality and token efficiency.